Match, target, and authorization are the three parts of a federation rule (`fdrl_...`), the resource in Workload Identity Federation for the Claude API that binds an identity provider's JWTs to a service account. Match lists the conditions an incoming JWT must satisfy. Target names the service account, a non-human identity in your Anthropic organization, that a matched JWT maps to. Authorization sets the OAuth `scope` granted on the minted token along with its `token_lifetime_seconds`.